A developer of a real estate research agent wrote a counter that tracks how long Claude Fable 5.2 has gone without telling the user anything. The counter never sees text in a `thinking` block, so it marks those steps as quiet every time.

The definition and one setting both matter. A silent step is a tool-calling step with no `text` block and no `thinking` block that contains text. Claude Fable 5.2 returns its updates between tool calls as `thinking` blocks, and at the default `thinking.display` of `"omitted"` every `thinking` block is empty. Counting under that setting can't tell real silence from hidden updates.

The developer sets `display` to `"updates"` (beta, `thinking-display-updates-2026-08-18` header) or to `"summarized"`, renders the non-empty `thinking` blocks, and counts only consecutive steps where both kinds of block give the user nothing to read.